`translate-many-listings`, part of the Translate Listings for Etsy plugin in the Claude marketplace, translates several Etsy listings into one language. The same words are used throughout the listings, and each listing is sent after approval. The skill is meant for cases such as a seller who wants to translate a section of the shop or a list of listings.